Claude-powered artifacts are artifacts, created by Claude in the Claude app, that interact with Claude through an API. That connection back to Claude is what turns an artifact into an AI-powered app. Anthropic, introducing the capability in its July 25, 2025 article "Build and share AI-powered apps with Claude," described the result as apps "where the economics actually work for sharing."